**Code review: validating Claude Tag Bundle instructions in Python**

A developer submitted this helper, which builds the JSON body for Update Bundle in the beta Claude Tag API. The `instructions` field sets the instructions of a Bundle.

```python
def build_body(text):
    if len(text) > 10_000:
        raise ValueError("too long")
    if text == "":
        return {"instructions": None}
    return {"instructions": text}
```

**Length check.** Python's `len(text)` counts characters, but the limit is 10,000 bytes of UTF-8. Text with multi-byte characters can pass this check and still get `400`. Measure the encoded form.

**Clearing with `None`.** The API clears instructions on either `null` or an empty string. However, some clients omit a `null` field, and an omitted `instructions` field changes nothing. The empty string avoids that silent no-op.

**Blank input.** A value such as `"   "` goes straight through. For a Bundle, non-empty text with no visible character returns `400`. A Slack channel's or workspace's instructions accept different values, and there such text clears them, so logic written for channels doesn't carry over.

```python
def build_body(text):
    if len(text.encode("utf-8")) > 10_000:
        raise ValueError("too long")
    if text.strip() == "":
        return {"instructions": ""}
    return {"instructions": text}
```

The revision treats white-space-only input as a request to clear, which is this application's choice. Other text is passed unchanged, and the API does no trimming of its own.

**Remaining gap.** The helper doesn't detect hidden characters such as control characters, directional formatting characters, or runs of invisible characters, so callers must still handle `400`. If a filter is added, it should keep tabs, line feeds, and carriage returns, which the API doesn't count as hidden. The API waives the visible-character and hidden-character checks when the submitted text exactly matches the stored instructions.